**Route each saved conversation back to where it was made**

A replay job that draws on transcripts from several accounts needs to know the origin of each one. Two destinations are valid for a stored Claude Fable 5.2 conversation: the account that generated it, and any account linked to that account. Sending it elsewhere costs part of the content, since the API discards one kind of block that came from a different account. The discarded part is Claude Fable 5.2's thinking blocks.